**Knowing a typecheck command versus enforcing it in Claude Code**

Writing the typecheck command into `CLAUDE.md`, the file Claude Code loads into every session, gives Claude the means to verify its work during a task:

```markdown
# Commands
- Typecheck: pnpm tsc --noEmit
```

Running it remains up to the model, because the entry is only information. A project may need more than that: Claude Code executing the typecheck on its own and returning Claude to the task on failure. That behavior is configured with a `Stop` hook, which the harness applies.